**Reading `does not belong to this workspace` on a fallback credit retry**

`fallback_credit_token: does not belong to this workspace` tells a developer that the retry and the refused request came from different workspaces. It is a 400 `invalid_request_error` from fallback credit, a Claude Platform beta (`fallback-credit-2026-07-01`) in which a token from a refusal is redeemed on a retry to another model. Send the retry from the workspace that got the refusal. Claude Models on Google Cloud (Google managed) and Amazon Bedrock have no workspaces, and there the token is bound to the caller identity.